Marcus, a test engineer, prefers to keep his hands on the keyboard. When Claude Code in VS Code asked for permission, one of the answers made him reach for the mouse, and he wants a key combination for it.

Claude Code 2.1.334 added one to the VS Code extension. It covers the "allow more" answer of a permission prompt, in the places where that answer previously asked for a click. The shortcut is Ctrl+Shift+Enter, and on macOS it is Cmd+Shift+Enter.

On his Windows workstation, Marcus presses Ctrl+Shift+Enter when such a prompt appears and he wants that answer. On his Mac laptop he presses Cmd+Shift+Enter. The same change also made the prompt's notices about ignored keys reach VoiceOver sooner.